When a Claude Console organization groups or filters its usage report by `service_tier`, the value `priority` marks Priority Tier traffic. That report comes from `/v1/organizations/usage_report/messages`, and within the legacy Usage and Cost API it is the way to follow this tier. Searching the cost report at `/v1/organizations/cost_report` won't turn up the matching charges, because Priority Tier uses a different billing model and the cost endpoint excludes it.